**`onInMeetingCallback` and `onMeetingEnded`**

`onInMeetingCallback` and `onMeetingEnded` are stored callbacks in the `onMeetingStatusChanged` example of the Zoom plugin's Windows Meeting SDK guide (`anthropics/knowledge-work-plugins`). They trigger the app's custom logic: the first runs on `MEETING_STATUS_INMEETING` and the second on `MEETING_STATUS_ENDED`. Each is checked for null with an `if` before it is called.

```cpp
        case MEETING_STATUS_ENDED:
            std::cout << "[MEETING] Status: ENDED (Reason: " << iResult << ")" << std::endl;
            if (onMeetingEnded) {
                onMeetingEnded();  // Trigger custom logic
            }
            break;
```